A museum's IT group wants a Claude agent to query the collection catalogue, which sits on an internal server. A contractor's proposal has the agent reach that server through an MCP tunnel and hosts everything on Claude Models on Google Cloud (Anthropic managed), the platform that Anthropic operates.

Those two choices conflict. MCP tunnels are not supported on Claude Models on Google Cloud (Anthropic managed). The status is a definite no, unlike features such as Managed Agents webhooks, which are unconfirmed on this platform and call for a test.

The mistake is easy to make because this platform otherwise mirrors the first-party Claude API's availability, and MCP tunnels are one of the few exceptions. When a platform doesn't support a feature, the options are the first-party Claude API surface or a different approach, so the proposal has to change either its platform or its way of reaching the catalogue.